**Q: Reviewing a PR that puts our Claude requests-per-minute and tokens-per-minute numbers in the proxy's config file as constants. Acceptable?**

I'd ask for a change. Anthropic adjusts these limits, and when that happens the constants drift away from what your organization really has. Have the proxy fetch the current values from the Rate Limits API, part of the Claude Platform Admin API, once when it starts and again on a schedule. In the Python SDK, with Admin API credentials, the read looks like this:

```python
client = anthropic.Anthropic()

for entry in client.organization.rate_limits.list():
    for limit in entry.limits:
        print(entry.group.type, limit.type, limit.value)
```

The same advice holds for any gateway that throttles traffic before it reaches the Claude API.